Dele, a software engineer on a bank's internal tools team, is asked to design an assistant that keeps working on a task after everyone has logged off and resumes when news arrives. He has only built chat interfaces, so he needs to know which design questions to settle.

What he has been asked for resembles a long-running, event-based agent: one that runs in the background, wakes up when something happens and carries work forward without being prompted. The on-demand webinar "Building Long-Running Agents for Finance with Rogo and Claude", from Anthropic and Rogo, covers how to build one under these topics:

- triggers
- keeping state across sessions
- tools and computer use
- where a person checks in

Dele can use those four topics as headings in his design document. The last one means the webinar treats human check-ins as part of building the agent.